**Claude Code through Claude Enterprise with ZDR**

Claude Code used through Claude Enterprise with zero data retention (ZDR) needs retention set up before it can use covered models, the Mythos-class and other designated models whose prompts and outputs are retained for 30 days. Anthropic is releasing controls in the admin console so that the organization's Primary Owner can change the retention setting directly. Anthropic can also help set up a separate sandbox org for an organization that would rather not touch its production org yet.